# Taking over an older MCP tunnel install: identify its generation first

Someone who inherits an MCP tunnel stack for Claude Enterprise should find out whether it dates from the research preview before changing anything.

**1. Look at the tunnel's page.** An Owner opens it from **Organization settings > Tunnels** in claude.ai. A page without a **Connect tokens** section marks a research preview tunnel, and the fix is the upgrade from research preview. A **Beta** badge or **Beta token** indicates the same origin. For such a tunnel, the current troubleshooting steps apply only on release 3.0.0 or later. On an earlier release, upgrade or contact your Anthropic account team.

**2. Choose a Helm chart line.** Applying chart 3 to a chart 2 release stops with `this release runs chart 2.x, and this is chart 3.x`.

| | Move to chart 3 | Remain on chart 2 |
| --- | --- | --- |
| Name in the chart address | `tunnel` | `mcp-tunnel`, regardless of the install's name |
| Values | A new `values.yaml` | No `tunnel.connectTokenSecret` |
| Procedure | The upgrade from research preview | Use the chart 2 address |

**3. Know where setup failures are recorded.** The setup component writes `init failed` and the cause. When a status such as 401 comes after `registering certificate`, that status selects the fix. On a Helm install named `mcp-tunnel`, read the log this way, and substitute the install's own name if it has another:

```bash
kubectl -n mcp-tunnel logs job/mcp-tunnel-setup
```

Once the cause is corrected, run setup again, unless the fix for that error specifies another step.

**4. Translate names on Docker Compose.** The log keeps the chart's vocabulary there. Read `tunnel.id` as `TUNNEL_ID` and `tunnel.domain` as `TUNNEL_DOMAIN`, both in `.env`. Each key of the `mcp-tunnel` Secret corresponds to a file in `data/`.